A developer who wants to log the Claude API request ID for a call made with the OpenAI SDK should not look for it under `request-id`. Anthropic's OpenAI compatibility layer delivers the ID under OpenAI's header name in place of that one. The header to read is `x-request-id`, and the layer supports it fully, so logging code that already uses OpenAI's name will capture Claude's request ID.